A technology reporter is writing about AI in corporate security and wants one documented case with real numbers: how much software was examined, what turned up, and whether anyone had exploited it.

Comcast, a global media and technology company, offers such a case, as reported in Anthropic's article of October 6, 2026. Comcast took part in Project Glasswing, Anthropic's limited access program for defenders of critical infrastructure. It used Claude Mythos Preview in an assessment covering 258 business-critical systems and approximately 170 million lines of code.

During that assessment, Comcast used the model to identify a critical authentication vulnerability in a public-facing platform. The issue could have allowed an attacker to bypass authentication controls. The reporter should keep the outcome precise: the vulnerability was remediated before any evidence of exploitation was observed.